**Adding pathology slide analysis for a Team or Enterprise organization**

When a team on a Claude Team or Enterprise plan wants to query H&E pathology slides through Owkin's Pathology Explorer agent, the setup belongs to the Organization Owner. Starting from Admin settings > Connectors, the Owner clicks "Browse connectors", chooses "Owkin" there, and finishes with "Add to your team". This sequence adds the Owkin connector to the team.